# The plugin object in the Claude Enterprise Plugins API

The Plugins API is available only to Claude Enterprise organizations, not to Claude Console organizations or organizations with HIPAA readiness enabled. It represents each plugin with a plugin object. The plugin can sit in one of the organization's marketplaces or in a member's personal marketplace.

A plugin has a version history, and the version that members receive is the *served* version. Six fields describe that version: `display_name`, `description`, `manifest_version`, `content_scan`, `components`, and `reach`. The last reads `contained`, `privileged`, `remote`, or `null`. A single call to `GET /v1/organizations/plugins` therefore shows what members are being served.

Identifiers carry a prefix that tells you their kind. The plugin's `id` starts with `plugin_`, and `marketplace_id` starts with `marketplace_`. Two fields start with `pluginver_`: `served_version_id` names the version members get, and `latest_version_id` names the newest one. The boolean `served_version_pinned` is `false` until the plugin is pinned and remains `true` afterward.

Ownership and authorship are separate fields. `owner` is `{"type": "organization"}`, or `{"type": "user", "user_id": "user_..."}` for a member's personal marketplace. An organization-owned plugin reports its organization-wide installation value in `organization_installation_preference`, and `organization_installation_preference_inherited` says whether the value comes from the marketplace's default. A member-owned plugin has `null` in both.

`created_by` records who made the plugin. A person in claude.ai appears as `{"type": "user_actor", "user_id": "user_...", "email_address": "..."}`, where `email_address` might be `null`. An API key appears as `{"type": "api_actor", "api_key_id": "apikey_..."}`. Other actor types might appear. When no creator is recorded, as with plugins synchronized from Git, the field is `null`.